**Curative, the health insurer building agents on Claude: funding and size?**

Anthropic's article of November 10, 2026, "How Curative is building a national provider network with agents on Claude," reported a $150M Series B round at a $1.275B valuation. On the customer side, it put Curative at 165,000+ members and 1,200+ employers as of December 2025, nearly a year before the article appeared. Employers are counted because they are the buyers: Curative sells its health insurance to employers.